Getting an overview of an ML or AI research area means learning its main lines of work and its leading authors. Claude can assemble that kind of map, and include generated research hypotheses in it, through a connector listed on the Claude marketplace. The connector is Lacuna Research, which queries the Lacuna knowledge graph of machine learning and AI research.